**I already cleared `ANTHROPIC_API_KEY`. Can anything else shadow my `ant` login in Terraform?**

Yes, `ANTHROPIC_AUTH_TOKEN` can. In the credential lookup order of the Anthropic Terraform provider (beta), each of the two environment variables overrides the profile, the named configuration file that `ant auth login` saves. One exported variable is enough, so removing the API key solves only half the problem if your shell also exports the token.

For the provider to use your login, remove whichever variable is set, in the shell where you run Terraform:

```bash
unset ANTHROPIC_API_KEY
unset ANTHROPIC_AUTH_TOKEN

ant auth login
terraform plan
```

With neither variable exported, the provider uses the profile from your terminal sign-in.